# Architecture decision record: adopting Claude Opus 5.6 across two organizations

**Context.** Our example company runs a support assistant on Claude Opus 4.8 through the Claude API. It has two organizations, one per product line, stores conversations for later replay, and holds a Priority Tier commitment.

**Decision 1: record the originating organization with every conversation.** Thinking blocks, which hold the model's reasoning, work on Claude Opus 5.6 only in the account that produced them or in a linked account. On the Claude API the account is the organization. Anywhere else the API drops the blocks, so each replay goes through the original organization. If conversations must cross between our two, we ask our account team about linking them.

**Decision 2: plan capacity apart from the commitment.** Claude Opus 5.6 has no Priority Tier support. On the Claude API it shares rate limits with Claude Opus 5.5, custom limits included. Its ramp limit is its own, so heavy traffic moves in stages.

**Decision 3: state the effort level.** Requests set `output_config.effort` (java, php: `outputConfig.effort`; csharp, go: `OutputConfig.Effort`) to `high`. Omitting it gives `medium` on Claude Opus 5.6, a level below the `high` default of Claude Opus 4.8. That drop applies equally to Claude Opus 5, 4.7, 4.6 and 4.5, Claude Sonnet 5.5 and Claude Sonnet 5. Testing several levels remains open to us.

**Decision 4: never trim history when leaving the model.** A rollback or refusal fallback sends the whole conversation. The API discards thinking blocks the other model can't read, without billing them.

**Consequences.** Turns served by another model proceed without the reasoning of Claude Opus 5.6, which no other model can use. Since the blocks stay in our stored history, Claude Opus 5.6 reads them again after a switch back.